**What every listed session is guaranteed to carry**

A session picker built on the TypeScript Agent SDK can count on three values for each session without checking for `undefined`: a UUID, a title to display, and a modification time in milliseconds since epoch. On the `SDKSessionInfo` records that `listSessions()` returns, these are `sessionId`, `summary` and `lastModified`. The text in `summary` can come from a custom title, the most recent prompt, an auto-generated summary, or the first prompt.

```typescript
import { listSessions } from "@anthropic-ai/claude-agent-sdk";

const sessions = await listSessions({ dir: "/path/to/project" });
const rows = sessions.map((s) => ({
  id: s.sessionId,
  title: s.summary,
  modifiedMs: s.lastModified
}));
```